The `content` of a mid-conversation system message in the Claude API holds text and nothing else. In a request that preserves the prompt cache, this message goes last in `messages`, while the top-level system block marked with `cache_control` is resent byte for byte. The request body fragment below applies to supporting models, such as Claude Opus 4.8, and supporting platforms. It does not apply to Claude Sonnet 5.

```json
"system": [{"type": "text", "text": "<stable core>", "cache_control": {"type": "ephemeral"}}],
"messages": [
  ...history,
  {"role": "user", "content": "..."},
  {"role": "system", "content": "Terse mode enabled - keep responses under 40 words."}
]
```